Claude Slides produces a better deck the more context Claude has. If the deck comes out generic and misses your points, the cause is that Claude had little to work from. The fix is to give it more material, such as your notes, the source file or the earlier conversation, and then ask for the deck again.